**Q: What's the rule of thumb for which parts of an `AsyncAPIResponse` get an `await`? I keep guessing wrong in the `anthropic` Python SDK 1.x.**

Await the body and never the metadata. `AsyncAPIResponse` is what `.with_raw_response` returns on async clients in 1.x, and its body readers are asynchronous: `await r.parse()`, `await r.json()`, `await r.text()` and `await r.read()`. To go through the body in chunks, use `async for chunk in r.iter_bytes():`.

Everything that describes the response stays a plain attribute: `.headers`, `.status_code`, `.url`, `.request_id`, `.retries_taken`, `.http_response` and `.elapsed`.

```python
r = await client.messages.with_raw_response.create(...)
print(r.url, r.retries_taken)   # plain attributes
payload = await r.json()        # body read
```